The same identifier can turn up spelled two ways, such as `451` against `00451` or `4471B` against `PN-4471-B`. Claude for Manufacturing's sample profile labels the first mismatch "leading zeros" and the second "format drift". Each approved fix becomes its own row recording the Rule, the Source spelling, what it Matches, who it was Approved by, and the Date. Those rows make up the `### Approved normalizations` table in the plant profile template.